The network team at a manufacturing company blocks inbound traffic from unknown addresses by default. Ikenna, who maintains the company's remote MCP server for parts inventory, needs Claude's requests to get through, and he has been guessing at addresses by reading rejected entries in the firewall log.

Guessing is unnecessary, because Anthropic provides a list of its outbound IP addresses. A developer of a remote MCP server who needs to allowlist Anthropic, whether for firewall rules or for conditional access, can take the addresses from that list. Ikenna hands the list to the network team for the firewall rules and to whoever manages the conditional access policy. It is also worth checking that a reverse proxy, API gateway, or WAF in front of the token endpoint isn't holding responses, since Claude waits only up to 10 seconds for that endpoint and up to 30 seconds for refresh requests.